**jq's `//` fallback in the configuration-driven hook example**

The `//` operator in jq supplies a fallback value, and the example Configuration-Driven Hooks script in the plugin-dev hook-development reference uses it for both settings it reads. `strictMode` falls back to `false`, and `maxFileSize` falls back to `1000000`. If the configuration file does not exist at all, the Claude Code hook script's `else` branch assigns identical defaults directly.

```bash
CONFIG_FILE="$CLAUDE_PROJECT_DIR/.claude/my-plugin.local.json"

if [ -f "$CONFIG_FILE" ]; then
  strict_mode=$(jq -r '.strictMode // false' "$CONFIG_FILE")
  max_file_size=$(jq -r '.maxFileSize // 1000000' "$CONFIG_FILE")
else
  strict_mode=false
  max_file_size=1000000
fi
```